Several proposals seek to extend Resources in the Model Context Protocol, and the Filesystems Working Group aims to bring them together as a single coherent design. Streaming for binary content delivery is proposed as `resources/stream`, which comes from SEP-2532 (Resource Streaming for Binary Content Delivery). Creating and deleting resources is proposed as `resources/create` and `resources/delete`, which come from SEP-2571 (Resource Submission for Agent Coordination).